# Claude Cowork: Agentic Work Without a Terminal

Claude Cowork, offered on paid Claude plans (Pro, Max, Ultra, Team and Enterprise), extends the agentic capabilities of Claude Code to knowledge work beyond coding. "Agentic" here means that Claude takes on a complex, multi-step task and carries it out on the user's behalf, rather than replying to prompts one at a time. Cowork is built on the same agentic architecture that powers Claude Code, but it requires no terminal. A person describes the outcome they want, steps away, and comes back to finished work, which might be formatted documents, organized files or synthesized research.

Three properties make this hand-off possible.

**Sub-agent coordination.** Claude divides complex work into smaller tasks and coordinates parallel workstreams to complete them.

**Long-running tasks.** Cowork can work on a complex task for an extended period, and conversation timeouts and context limits don't interrupt its progress.

**Sessions in the cloud.** Cowork runs sessions remotely, so both the sessions and their files belong to the user's Claude account and are available across desktop, web and mobile. In a cloud session, Claude continues working after the laptop is closed or the user walks away. Someone can begin a task on one surface, steer it from a second, and collect the output wherever they happen to be.

What comes back is meant to be a polished deliverable. Cowork generates Excel spreadsheets whose formulas work, PowerPoint presentations and formatted documents. The spreadsheets and slides that it produces can be edited further with Claude for Excel and PowerPoint.

Because Cowork is agentic and has internet access, it also carries unique risks.